Claude Ultra includes $200 USD of Claude API credits each billing cycle, compared with $100 USD on Claude Max. A subscriber who upgrades from Max to Ultra doesn't wait empty-handed for the next cycle: prorated API credits arrive right away, and the $200 USD follows each billing cycle. Subscriptions through Google Play have different timing, with the $200 USD credit arriving later, by the next renewal at the latest.